The `memory` tool and the sub-agents are the subjects of two removal experiments in the Chief of Staff breakout of Anthropic's agent-sdk-workshop, both made by editing `config.py`. Removing `memory` tests how much worse the agent gets at remembering the executive's stated preferences between runs. Removing the sub-agents entirely, which in the starting config are `summarizer` and `writer`, tests whether the agent's drafts become messier once it can't delegate to `writer`.